Updating a status label from a Claude Messages API stream follows two rules: show the latest non-empty line, and ignore any event whose `thinking` string is empty. Of the two server-sent events below, only the second should change the label.

```sse
event: content_block_delta
data: {"type":"content_block_delta","index":0,"delta":{"type":"thinking_delta","thinking":""}}

event: content_block_delta
data: {"type":"content_block_delta","index":0,"delta":{"type":"thinking_delta","thinking":"Outlining the bulk copy and change capture step.\n"}}
```

The newline-terminated text is a thinking title, a beta status line requested with `display: "titles"` and the `thinking-display-titles-2026-12-01` beta. One title occupies one `thinking_delta` event.